Copywriters at a greeting-card company spent a week trying prompts by hand in the playground of the Claude Console. Now the developer's per-key usage importer crashes on rows whose key is missing.

Those rows are legitimate. In the legacy Usage and Cost API, usage from the playground, and from the legacy Anthropic Workbench before it, is not associated with an API key. Its `api_key_id` is `null`, even when the report is grouped by that dimension:

```bash
curl "https://api.anthropic.com/v1/organizations/usage_report/messages?\
starting_at=2025-01-01T00:00:00Z&\
ending_at=2025-01-08T00:00:00Z&\
group_by[]=api_key_id&\
bucket_width=1d" \
  -H "anthropic-version: 2026-10-21" \
  -H "x-api-key: $ANTHROPIC_ADMIN_KEY"
```

The importer should accept `null` in that field and keep the tokens in its totals. This Admin API endpoint supports Claude Console organizations, while new integrations should go to the Usage and Cost Analytics API, which is in beta.